`client.messages().create(params)` returns a `StructuredMessage<T>` in the Claude Java SDK when `params` is a `StructuredMessageCreateParams<T>`, the request type for structured outputs (Claude replies in schema-shaped JSON). Stream the content blocks, keep the text ones, take the first, and call `.text()` to get the parsed `T`. An `ObjectMapper` can serialize that object again.

```java
StructuredMessage<ContactInfo> response = client.messages().create(params);
ContactInfo contact = response.content().stream()
    .flatMap(block -> block.text().stream())
    .findFirst().orElseThrow().text();
IO.println(new ObjectMapper().writeValueAsString(contact));
```

For a sales email about John Smith, this prints `{"name":"John Smith","email":"john@example.com","plan_interest":"Enterprise","demo_requested":true}`.